Minutes can pass between receiving Claude's `wait` call and answering it when you use async tools on the Claude Messages API, and an error can strike in that gap. Had the response been stored on arrival, the history would then end with tool calls that have no results. Avoid this by keeping the response in a local variable through the wait and preparing its results first. Only then append the assistant turn to `messages`, directly followed by the results.

```python
# after the wait has ended and results is complete:
messages.append({"role": "assistant", "content": response.content})
messages.append({"role": "user", "content": results})
```